A security tooling developer named Rafael wants to pull the repository owner out of the identity token that his pipeline presents and keep it under a short name on the Claude API side. He spots a body field that looks made for this, fills it in, and receives HTTP 400.

The field is `attributes` on the Claude API's beta Update Federation Rule endpoint, which edits the federation rules that bind external OIDC identities to Anthropic. It is meant to replace a map of CEL expressions, shaped `{name: expr}`, that extract named values from the token's claims, with null clearing them. The field is not yet supported, and any non-empty value is rejected with 400, including this one:

```json
{"attributes": {"owner": "claims.repository_owner"}}
```

Rafael drops `attributes` from the body and resends his other changes to `POST /v1/organizations/federation_rules/{federation_rule_id}` with his `org:admin` OAuth token.